**Going back one page in the Claude model list**

An interface that pages through available models needs a way to step backward. On List Models (`GET /v1/models`, beta Claude API), the query parameter for that is `before_id`, which asks for the results that come immediately before a given object. The ID to send is the one at the start of the current page's `data` array, and the response provides it directly in `first_id`. That field can be null as well as a string.